**Making tool narration match an app's voice**

An invoicing app wants Claude's comments around a `create_invoice` call to be formal and to mention what is being created. Those comments are ordinary assistant text in the Messages API response, and prompting shapes them. The developer can state the tone and the expected content in the system prompt, and can add sample remarks to the prompt as `<examples>`. Both techniques steer style and content. The wording can still differ between responses, which means the app should display the text and not parse it for a fixed pattern.